A meal-kit subscription business has a Python data job, a TypeScript web backend and an older Ruby admin tool. A developer adding Claude Managed Agents to all three expects to learn three different ways of reaching agents and sessions, and has started a cheat sheet with a column per language.

For these three languages, the namespace entry is identical. In the Anthropic Python, TypeScript and Ruby SDKs, the beta Managed Agents namespaces on the client object are:

```
client.beta.agents
client.beta.sessions
```

Both sit under `beta`, since Managed Agents support in the SDKs is beta. The shared spelling applies to the namespaces. For method signatures and parameter shapes, she checks each language's own repository: `anthropics/anthropic-sdk-python`, `anthropics/anthropic-sdk-typescript` and `anthropics/anthropic-sdk-ruby`.